An operations technician, Ngozi, wants a "collect diagnostics" button in her company's Linux video tool that records the toolkit version, exports logs and can clear old exports. The Zoom Video SDK for Linux covers this with three utility methods on `IZoomVideoSDK`, its main interface. `getSDKVersion()` and `exportLog()` each return a `const zchar_t*`. `cleanAllExportedLogs()` returns a `ZoomVideoSDKErrors` value instead. While reading the utilities in the Linux API reference of the partner-built Zoom plugin for Claude, Ngozi also meets `IVideoSDKVector`, the SDK's vector collection class, which appears in callback parameters such as `IVideoSDKVector<IZoomVideoSDKUser*>* userList`.

```cpp
void diagnostics(IZoomVideoSDK* sdk) {
    const zchar_t* version = sdk->getSDKVersion();
    const zchar_t* exported = sdk->exportLog();
}

ZoomVideoSDKErrors clearExports(IZoomVideoSDK* sdk) {
    return sdk->cleanAllExportedLogs();
}
```